Anil drives an auto-rickshaw in Nagpur and once entered a wrong digit while paying his water bill. He has been wary of keying in rupee figures ever since. Before trying a bill checker in Claude, he wants to know where the number on the screen comes from.

The listing for MyBills AI, a Claude marketplace plugin for Indian household bills, addresses this directly: "The amount always comes from the company and is never typed or changed." The company here is the one that issues the bill, in Anil's case his water supplier. He identifies the bill by picking the company and sending the number printed on it, and MyBills AI fetches the bill from that company. According to the listing, neither step involves entering or editing the amount.